# How to write a Claude Code skill that logs to a per-session file

This skill has Claude write the text you pass into a log file named after the current Claude Code session.

1. Create `.claude/skills/session-logger/SKILL.md` with this content:

```yaml
---
name: session-logger
description: Log activity for this session
---

Log the following to logs/${CLAUDE_SESSION_ID}.log:

$ARGUMENTS
```

2. Invoke it with the text to record, for example `/session-logger finished the parser refactor`.

Two substitutions do the work. `${CLAUDE_SESSION_ID}` becomes the ID of the current session, which suits logging, session-specific files and correlating a skill's output with the session that produced it. `$ARGUMENTS` becomes everything typed after the command, as typed. If the body had no placeholder to receive the text, Claude Code would append it as `ARGUMENTS: <value>` instead.

3. Optionally, adapt the instructions to the active effort setting. `${CLAUDE_EFFORT}` expands to the current effort level, one of `low`, `medium`, `high`, `xhigh`, or `max`. A line like this can go in the body:

```markdown
The effort level is ${CLAUDE_EFFORT}. At low or medium, log one line. Otherwise add a short summary.
```

4. Know what happens to placeholder-like text in your messages. When the value you pass contains something like `$1` or `$ARGUMENTS`, Claude Code inserts it literally and doesn't expand it, so `/session-logger renamed $1 in the script` reaches Claude with `$1` intact. Variables of the `${CLAUDE_*}` form, such as `${CLAUDE_SKILL_DIR}`, are still replaced after Claude Code inserts the arguments.